After switching beta headers, the developer of a restaurant ordering assistant notices two unfamiliar items at the top of a reply, ahead of anything Claude wrote. The app connects to a menu server and a delivery server.

Those items are `mcp_tool_listing` blocks from the MCP connector (beta), which links the Messages API to remote Model Context Protocol (MCP) servers. They appear with the `mcp-client-2026-09-15` or `mcp-client-2026-11-21` header. When the API asks a server for its tools while producing a response, the response opens with one block per server asked, so two servers asked means two blocks.

```json
{
  "type": "mcp_tool_listing",
  "mcp_server_name": "example-mcp",
  "tools": [
    {
      "name": "echo",
      "description": "Returns the text it receives.",
      "input_schema": {
        "type": "object",
        "properties": { "text": { "type": "string" } },
        "required": ["text"]
      }
    }
  ]
}
```

`mcp_server_name` says which server the list describes. Every entry in `tools` has a `name`, a `description` and an `input_schema`.